**`bundle_attachment_not_supported` in the Claude Tag organization API (beta)**

In Anthropic's beta Claude Tag organization API, `bundle_attachment_not_supported` is an HTTP 400 error about a Bundle, the resource that holds Bundle Domains and grants access to repositories. The code means that the Bundle has an attachment which this API does not support editing. As a result, the Bundle can be changed only in claude.ai. The details object, `BetaBundleAttachmentNotSupportedErrorDetails`, repeats the code in `error_code`.

```
details: BetaBundleAttachmentNotSupportedErrorDetails
  error_code: "bundle_attachment_not_supported"
```